OpenTelemetry (OTEL) events from Cowork and Claude Code share organization and user identifiers with records from Anthropic's Compliance API. Because of those common identifiers, the two data sets can be joined. OTEL supplies per-event telemetry streamed to infrastructure you run, and the Compliance API supplies records retrieved from Anthropic, including retained per-session transcripts, so a join relates both for the same organization and user.